An administrator searching for a record of each time label blocking refused content in Claude's Microsoft 365 connector won't find a separate event for it in Claude's audit logs. Configuration changes are traceable, though. A change to the blocked labels is recorded, and so is connecting or disconnecting a Microsoft Entra tenant. For Enterprise organizations, those entries go into the organization's audit logs.